**Runbook: retiring an old CI identity from Workload Identity Federation (Claude Python SDK)**

Use this procedure when a pipeline has been shut down and its Workload Identity Federation (WIF) service account and issuer are no longer needed. It assumes an administrator has signed in with the `org:admin` scope, exported the token to `ANTHROPIC_AUTH_TOKEN` and unset `ANTHROPIC_API_KEY`.

**1. Find the IDs.** Service accounts start with `svac_` and issuers with `fdis_`. Both list results can be looped over directly.

```python
import anthropic

client = anthropic.Anthropic()

for account in client.organization.service_accounts.list(limit=20):
    print(account.id, account.name)
for issuer in client.organization.federation.issuers.list(limit=20):
    print(issuer.id, issuer.name)
```

Rules, which bind an issuer to a service account, are reached at `client.organization.federation.rules`. The `ant` CLI equivalents are `ant organization:service-accounts`, `ant organization:federation:issuers` and `ant organization:federation:rules`.

**2. Inspect each candidate.** Send `GET` to `/v1/organizations/service_accounts/{service_account_id}` or `/v1/organizations/federation_issuers/{issuer_id}`.

**3. Decide whether an edit is enough.** `POST` on those same paths updates the resource. One limit applies to issuers: OAuth callers cannot update an issuer that backs a rule with an `oauth_scope` other than `workspace:developer` or `workspace:inference`. An issuer behind an `org:admin` rule is one such case.

**4. Archive.** Pass the ID as the argument. The returned object includes `archived_at`, which belongs in the change record.

```python
account = client.organization.service_accounts.archive(
    "svac_01ABCDEFabcdef0123456789XY"
)
issuer = client.organization.federation.issuers.archive(
    "fdis_01ABCDEFabcdef0123456789XY"
)
print(account.archived_at, issuer.archived_at)
```